Fatima teaches secondary school chemistry and has written out how she wants quizzes built. She used to paste those directions into her AI agent whenever she needed a quiz. She would like the agent to pull them in when quiz work comes up and leave them aside when she is drafting a parent email.

Agent Skills behave this way. A skill is a folder containing a `SKILL.md` file, and agents load it in three stages: discovery, activation and execution. Activation is the stage Fatima cares about. When a task matches a skill's description, the agent reads the full `SKILL.md` instructions into context.

She saves her directions as a skill whose `description` says it builds chemistry quizzes. A request for a quiz on acids matches that description and brings in the full instructions, while the parent email doesn't match it.